# Retry, discard or continue: a policy table for Claude Sonnet 5.6

An application that calls Claude Sonnet 5.6 through the Messages API meets several kinds of incomplete result, and each has its own remedy. The first five rows concern structured outputs (JSON that follows a schema) and strict tool use (tools marked `strict: true`). Upgrade to the latest version of your SDK before applying those rows.

| What you observe | Action |
|---|---|
| 429 or 529 error | Retry. The API can return these while compiling a JSON output schema. |
| Stop reason `schema_enforcement_failed` | Drop the response and try again, up to a fixed limit. Amazon Bedrock returns an error instead of this stop reason. |
| Any stop reason other than `end_turn` or `tool_use` | Don't use the JSON and don't execute tools. JSON belongs to `end_turn`, and tool execution belongs to `tool_use`. |
| Streamed tool call lacking `content_block_stop` | Discard the call: never run it and never return it in the history. An `error` event can end that stream. |
| A quiet stream | Wait. Events can be as much as 30 seconds apart because output comes in larger pieces, so lengthen short idle timeouts. |
| Interrupted prose reply | Ask for the rest in a user message. |

The last row replaces a technique from Claude Sonnet 4.5, Sonnet 4 and Haiku 4.5, where partial text could be placed in a final assistant turn, known as a prefill. Claude Sonnet 5.6 rejects that with a 400 error, so quote the partial text from the user side:

```text
Your previous response was interrupted and ended with `[previous_response]`. Continue from where you left off.
```

Substitute the text that you received for `[previous_response]`.